An Amazon Bedrock API key is not a credential that Claude Managed Agents accepts. For that reason, a Terraform run against Claude Managed Agents on Amazon Bedrock (`platform = "bedrock"` in the Anthropic provider block) stops if the environment sets one particular variable. Check your shell or pipeline job before running Terraform, and unset `AWS_BEARER_TOKEN_BEDROCK` if it is there.